**Q: I thought I had to pick one mode per agent: workflows, subagents, or an advisor. Do I need three separate agents in Claude Managed Agents?**

No, one agent can have all three. Dynamic workflows (background programs that run many agents), subagents (agents it delegates to directly) and an advisor (a model it consults for guidance) are settings in the same `multiagent` block:

```json
{
  "multiagent": {
    "type": "multiagent_20261001",
    "workflows": {
      "type": "enabled",
      "predefined_agents": [{ "type": "agent", "id": "agent_01Lm4cV8yQ2tNs7XbKdR5h" }]
    },
    "subagents": {
      "type": "enabled",
      "predefined_agents": [{ "type": "agent", "id": "agent_01J8XkN5uT3vHpLqRfWdY2" }]
    },
    "advisor": { "type": "enabled", "model": "claude-opus-5-6" }
  }
}
```

Here a workflow can use one agent you created, another is listed as a subagent, and `claude-opus-5-6` is the advisor. Managed Agents is in beta. Amazon Bedrock offers neither the `multiagent_20261001` type nor advisor models.